Months ago, an insurance-quote startup saved a copy of the repositories Claude could write to. A developer now resends that old copy to restore it, assuming nothing in it needs fresh checks, and the request is refused.

In the Claude Tag API (beta, for Claude Enterprise organizations only), Update Bundle Repositories judges entries against a current read of the Bundle, the access unit attached to Slack channels or workspaces. An entry counts as added when today's read doesn't return it in that same list. A name seen only in an earlier read is therefore added, and so is `acme/api` when it replaces `acme/*`. Every added entry must belong to a connected GitHub organization, and one that names a single repository must be reachable by the GitHub App. The developer should compare the copy with Get Bundle Repositories and check those two conditions for each difference.